**`mkdir -p` and `-v` in the example spawn script**

The `mkdir -p` line and the `-v` flag work as a pair in Anthropic's example spawn script for self-hosted Claude Managed Agents (beta) sandboxes. The first creates a host directory named after the session ID, and the second mounts it at `/workspace`, so deliverables survive the exit of the `docker run --rm` sandbox. You choose the parent directory; `/host/outputs` is the example's name for it. Intermediate files and the downloaded `skills/` tree land in the mount too.

```bash
mkdir -p "/host/outputs/$ANTHROPIC_SESSION_ID"
exec docker run --rm \
  -e ANTHROPIC_SESSION_ID -e ANTHROPIC_WORK_ID \
  -e ANTHROPIC_ENVIRONMENT_ID -e ANTHROPIC_BASE_URL \
  -e ANTHROPIC_WORK_SECRET \
  -v "/host/outputs/$ANTHROPIC_SESSION_ID":/workspace \
  your-image
```